Elastic Cloud Serverless is a plugin listed in the Claude marketplace. It connects Claude to a user's Elastic Cloud Serverless project so that the user can search and analyze their data using natural language. The listing carries the tagline "Search, Observe, and Protect your Elasticsearch Data" and offers an "Add to Claude" link.